Can a museum's loans system release a painting because the session history shows a tool result reading "curator approved"? Not in a Claude Managed Agents session created with `async_tools={"type": "enabled"}`.

With async tools the agent runs scripts that make tool calls, and a script can send a custom tool's result itself if its calls can use a credential that the API accepts for that. Such a `user.custom_tool_result` isn't proof of approval. A result that appears before you send yours isn't yours, and the call ID doesn't show who wrote a later one.

Keep your own record of what the curator allowed and check it in the code that performs the release. In this Python example, `approved` holds the IDs of the calls that this client allowed:

```python
approved: set[str] = set()

def check_approval(call) -> None:
    if call.evaluated_permission == "ask" and call.id not in approved:
        raise PermissionError("this client didn't approve the call")
```